**`NewBetaUserMessage` and `NewBetaTextBlock`**

`anthropic.NewBetaUserMessage` builds a user message, and `anthropic.NewBetaTextBlock` builds the text block placed inside it. Both are Beta-namespace helpers in the Anthropic Go SDK. They are used for the beta tool runner, which runs Claude's tool use loop automatically, because its messages are a `[]anthropic.BetaMessageParam`. The slice is assigned to `Messages` inside `anthropic.BetaMessageNewParams`.

```go
Messages: []anthropic.BetaMessageParam{
    anthropic.NewBetaUserMessage(anthropic.NewBetaTextBlock("What's the weather in Paris?")),
},
```